# Keeping product analytics on the device

To stop Claude Desktop on third-party (3P) from sending any product analytics, set `disableNonessentialTelemetry` to `true`. The analytics in question cover session counts, adoption of features, and interactions with the UI, never prompts or responses, and show Anthropic usage in aggregate. Starting with version 20.3155.0, they may also carry what a new user answers when asked about their kind of work. For deployments on Claude Platform on AWS or Claude Models on Google Cloud (Anthropic managed), usage metrics can be tied by Anthropic to the organization's workspace. The name for this category is non-essential telemetry.